Two bets run at the same time for every AI-native founder: one on the product being built, and one on where the models will be in six months. That claim comes from the description of a Code with Claude session, "Building AI-native: what three founders bet on and what they'd change", a discussion whose participants are Madhav of Emergent, Shain of CFO Silvia and Varun of Clay.